An Inference hook, which routes governed prompts to an AI security server for an allow or deny verdict, has organization-wide reach in Claude Enterprise. A single hook governs conversations in all Claude products, including but not limited to claude.ai, Cowork, Claude Code, Claude for Microsoft 365, Claude Tag, and Claude in Chrome. It applies on the web, in the desktop or mobile apps, in the CLI, and in Slack. File checks (beta) cover less than this.